A developer adds a second reference site, `stats.example.org`, to the search list of a sports analytics agent. From then on, starting a session returns a 400 error. The agent runs on Claude Managed Agents (beta header `managed-agents-2026-04-01`) in a cloud environment with `limited` networking.

Under that networking mode, the environment's `allowed_hosts` list also applies to `web_search` and `web_fetch`. Session creation is rejected with a 400 when an enabled web tool has an `allowed_domains` entry falling outside `allowed_hosts`. Updating an existing session to add such an entry fails the same way.

There are two fixes. If the agent needs the site, add the host to the environment's `allowed_hosts`. If it does not, take the entry out of the tool's `allowed_domains`. In Java and PHP these fields are `allowedHosts` and `allowedDomains`; in C# and Go they are `AllowedHosts` and `AllowedDomains`.